An MCP App view opens in Claude without its framed website, the user usually sees no request to allow origins, and nothing the user allows changes the block. That pattern shows up where embedded sites aren't available for a custom connector, one added by URL. Availability covers only a limited set of organizations and doesn't extend to every conversation, which is why the view needs a fallback.